# Worked example: registering the Entra app for the local Microsoft 365 connector by hand

An administrator is preparing managed Windows and macOS devices for the local Microsoft 365 connector in Claude Desktop on 3P, the built-in server that calls Microsoft Graph from each device.

She opens **Entra admin center → App registrations → New registration**, names the app `Claude Desktop M365 Local` (any name works), and sets **Supported account types** to *Accounts in this organizational directory only*.

For browser sign-in, she goes to **Authentication**, opens **Redirect URI configuration**, and selects **Add redirect URI**. She picks the **Mobile and desktop applications** card, which is the Windows, UWP, and Console card and not the iOS / macOS one. The suggested URIs stay unchecked. She types `http://localhost` in **Custom redirect URIs** and selects **Configure**.

Brokered sign-in needs one broker redirect URI per operating system deployed to, so she selects **Edit** on the **Mobile and desktop applications** section, adds them, and saves. Entra then lists the `msauth` URI under a separate **iOS / macOS** section, which is expected.

Still under **Authentication**, on the **Settings** tab under **Web and SPA settings** (**Advanced settings** on older portals), she sets **Allow public client flows** to **Yes** and saves. Leaving it at No makes brokered silent token acquisition fail with `AADSTS7000218`. Against device-code phishing, she applies a tenant Conditional Access policy blocking the device-code flow, scoped to All resources instead of this registration.

Under **API permissions → Add a permission → Microsoft Graph → Delegated permissions**, she adds the default scopes and grants admin consent for the organization:

```
User.Read Mail.Read Mail.Read.Shared Calendars.Read
Calendars.Read.Shared Files.Read.All Sites.Read.All
Chat.Read OnlineMeetings.Read offline_access
```

From the overview page, she copies the **Application (client) ID** and **Directory (tenant) ID** for the Claude Desktop configuration.